Raj, a product analyst on a paid Claude plan with code execution enabled, opened a chat by pasting a year of customer interview transcripts. Claude replied with the error beginning "Your message will exceed the length limit for this chat."

His setup normally summarizes earlier messages automatically as context limits approach, but a very large first message is one of the rare cases where the length limit error still appears. The ways to deal with this error are:

- Break the content into smaller chunks and process them separately.
- Summarize or extract the key sections before sending them to Claude.
- Use Claude first to identify the most relevant portions of the content.
- Start a new conversation.

Raj chose the first, sending one quarter's transcripts at a time. Extracting only the passages about pricing would also have shortened the message.